**Prefill migration: a multiple-choice request**

A prefill is a final `assistant` message that Claude continues. A Claude Opus 4.5 request can use the prefill `The answer is (` with `max_tokens` of 1. To move it to a model that rejects prefills, change the model, remove the `assistant` message, ask in the system prompt for only the answer's letter, and set `max_tokens` high enough for the whole response. Read the letter from the `text` block, and don't join it to the prefill.

```python
import anthropic

message = anthropic.Anthropic().messages.create(
    model="claude-opus-5-6",
    max_tokens=1024,
    system="Reply with only the letter of the answer.",
    messages=[
        {
            "role": "user",
            "content": "What is Latin for ant? (A) Apoidea, (B) Rhopalocera, (C) Formicidae",
        }
    ],
)
print(next(block.text for block in message.content if block.type == "text"))
```